**How do I make one tool's output permanent while everything else gets cleared?**

Put that tool's name in `exclude_tools`. This option of `clear_tool_uses_20250919`, the Claude API strategy that clears old tool results as a conversation grows, takes a list of tool names. For each listed tool, the API never clears its tool uses or its results.

```json
{
  "type": "clear_tool_uses_20250919",
  "exclude_tools": ["web_search"]
}
```

With this edit in the `edits` array of `context_management`, web search calls and their findings stay available while other tools' results remain candidates for clearing. The default is no exclusions, so protecting a tool by name is something you opt into. Excluded results keep occupying context. Send the beta header `context-management-2025-06-27`, because context editing is in beta.